**Laptop policy doesn't follow the user to the server**

Fatima installed her company's policy enforcement on every laptop through central settings. She assumed that when engineers connect to remote machines from Claude Desktop, plugin automation there would be governed by the same enforcement.

It isn't. In an SSH remote session, the Claude Code engine runs on the host, and Claude Code on the host doesn't read the device's Claude Code managed settings. A policy mod that those device settings install isn't copied over. The plugin hooks that Claude Desktop does copy therefore run on the host without it, as the SSH user and outside the sandbox.

Fatima should install the policy mod through each host's Claude Code managed settings too, in addition to the devices. New managed settings can replace Claude Desktop's policy, including the sandbox, so she should follow "Add a key to Claude Code managed settings."